To make a word bold in a Slack message, wrap it in one asterisk on each side, as in `*text*`; the two-asterisk Markdown pattern `**bold**` is the wrong form there. Italics come from underscores (`_text_`), and struck-through text comes from tildes (`~text~`). These rules belong to mrkdwn, Slack's own markup syntax, and they appear in the formatting table of the `slack-messaging` skill in the partner-built Slack plugin at anthropics/knowledge-work-plugins.